**Handoff memo: the internal tools agent**

To the engineer taking over our integration with Claude Managed Agents (beta, header `managed-agents-2026-04-01`): three parts of the setup depend on platform rules that are easy to miss.

*The environment.* Our sessions use a `self_hosted` environment, and a prebuilt worker drives it. Worker configuration involves four things: `ant beta:worker` CLI flags, environment variables, filesystem paths and SDK helper options. In `self_hosted` sessions only, the integration must supply `agent_toolset` results through `user.tool_result` events, and the SDK helpers and CLI handle that automatically.

*The MCP servers.* The agent calls tools on two Model Context Protocol (MCP) servers. One is remote and exposes an HTTP endpoint, so Managed Agents connects to it as is. The other is private and is reached through an MCP tunnel. The transport to aim for is MCP's streamable HTTP. Our remote server is older and supports only SSE, a deprecated transport, yet it keeps working because the platform falls back automatically.

*Mid-session context.* We send `system.message` events to append privileged system-level context. Such a message governs the turn that it accompanies and every later turn, so it is the wrong place for a remark meant for one turn only. Acceptance depends on the model. If the agent's primary model doesn't support the event, the API rejects it with `model_does_not_support_mid_conversation_system`. Confirm support before changing the primary model.